When someone asks how a newsletter did, the Email Marketing for GoHighLevel plugin has a skill meant for that question. The answer comes in plain words and takes in the campaign's opens, clicks, unsubscribes, spam reports and bounces, along with what to do next. In this MakeBox plugin, the skill that gives it is named `check-email-results`.